**Q: I've hit two errors in the Ruby MCP tutorial client: `Tool execution failed` and `Anthropic::Errors::AuthenticationError`. Are they the same configuration problem?**

They point to different settings. In the Ruby client from the Model Context Protocol (MCP) "Build an MCP client" tutorial, `Tool execution failed` is about the tool, so verify that the environment variables which that tool requires are set.

`Anthropic::Errors::AuthenticationError` is about your Anthropic API key. Open the `.env` file and check that it contains a valid `ANTHROPIC_API_KEY`. The client loads that file with `dotenv` and uses the key to create its Anthropic client. Work through each error separately: the tool's own variables for the first, and the key in `.env` for the second.